A hotel group runs separate Slack workspaces for each brand under one company account. Its developer searches the Claude Tag API for an object representing that parent account and wonders whether every brand needs its own connection.

Slack's grouping of several workspaces under one company is an Enterprise Grid. In the Claude Tag API (beta, Claude Enterprise organizations only), the Grid itself isn't a resource and has no ID, so there is no such object to fetch.

Ownership does flow through the Grid. While the organization has an active connection to it, the organization also owns every workspace in the Grid that no other organization has connected. Once such a workspace is set up, meaning Claude Tag holds a settings record for it, the API treats it like any other. The developer works with each brand's `slws_` workspace ID, and a workspace connected by another organization stays outside the group's ownership.